**Continuing a conversation after a prefix check 400**

A conversation with Claude Sonnet 5.6 has just been rejected with a 400 error because its thinking blocks follow content that was edited. To keep it going, tell the Claude API to discard the invalid blocks on that conversation's subsequent requests. Limit this to the affected conversation: losing thinking carries a cost, and applying it everywhere to mask errors is discouraged. The instruction is a beta setting, enabled by the header `thinking-binding-controls-2026-08-01`: set `thinking.block_binding.prefix_mismatch_behavior` to `"drop_block"`.